Before requesting a copy of his Claude account, a graduate student on a Max plan wants to know what will be inside. He has uploaded dozens of PDFs of journal articles and is thinking of clearing them off his laptop.

He should keep those PDFs. A Claude data export leaves out the original files that a user uploaded. It also doesn't yet cover the saved Personal Finance dashboard.

What he does receive is his conversation data, the user data for his account, and any voice recordings he has shared with Anthropic. His saved monthly recaps are included as well, with some exceptions. Artifacts are listed as links. The export therefore preserves his discussions about the articles, while the articles themselves need to stay in his own storage.